Custom roles is the access level a member needs before being added as a smart reports delegate in Claude Enterprise, meaning a non-admin who runs reports on assigned groups, departments, or cost centers. It is set per member in Organization settings > Members. On the Manage access screen, users on another level appear greyed out with the label "Not on Custom roles". After changing their access level, close and reopen Manage access, then add them.